Clio, Anthropic's system for aggregated and privacy-preserving data analysis, has been through extensive testing, auditing and benchmarking. Anthropic conducted this work to validate that Clio's outputs contain no identifiable private information when the system is used for research purposes or to analyze aggregate product usage. The validation is stated for those purposes specifically. Details of the privacy evaluations are given in Anthropic's research paper on Clio.